# How to change settings in the computer-use-best-practices quickstart

Anthropic's computer-use-best-practices quickstart, a macOS computer-use reference agent in the claude-quickstarts repository, keeps every tunable setting on the `Config` dataclass in `constants.py`. The active instance is `constants.cfg`. Because the rest of the codebase reads `cfg.<field>`, settings have one source of truth. You can override any field without editing that file.

**1. Keep lasting choices in a TOML file.** Copy `config.example.toml`, set the fields you want, and point `CU_CONFIG` at the copy:

```bash
#   .env:      CU_CONFIG=config.toml
#   config.toml:
#     enable_advisor_tool = true
#     image_prune_strategy = "none"
#     extra_models = ["some-beta-model"]
```

**2. Set single fields with environment variables.** The pattern is `CU_<FIELD_NAME>=value`. These variables layer on top of the TOML file, so they win when both set the same field. Both kinds of override can go in `.env` or in your shell.

```bash
CU_ENABLE_BROWSER_USE_TOOLS=false CU_JPEG_QUALITY=85 \
  python -m computer_use "open Notes and type hello"
```

**3. Write values as strings.** The quickstart coerces them to the field's declared type: `"true"` becomes `True`, `"80"` becomes `80`, `"1280x720"` becomes `(1280, 720)`, and `"none"` becomes `None` for optional ints.

**4. Keep the agent off your desktop when the task only needs the web.** Setting `CU_ENABLE_COMPUTER_USE_TOOLS=false` disables the `computer` tool entirely and gives a browser-only run:

```bash
CU_ENABLE_COMPUTER_USE_TOOLS=false python -m computer_use \
  "Navigate to https://en.wikipedia.org/wiki/Special:Random three times, \
   take a screenshot each time, then summarize what you saw."
```

The README strongly discourages running the agent outside a virtual machine and recommends a disposable macOS VM.